The Claude API offers fast mode through the Messages API for these models:

| Model | Model ID | Status |
| --- | --- | --- |
| Claude Fable 5.2 | `claude-fable-5-2` | Available |
| Claude Mythos 5.2 | `claude-mythos-5-2` | Available |
| Claude Opus 5.5 | `claude-opus-5-5` | Available |
| Claude Opus 5 | `claude-opus-5` | Research preview |

Fast mode runs the same model with faster inference, and a request opts in with `speed: "fast"`. Claude Opus 5 additionally needs the `fast-mode-2026-02-01` beta header and access arranged through your account manager.